References are the approach that "A field guide to Claude Fable 5" (July 6, 2026) recommends when a user can't describe what they want in detail. Diagrams, documentation or pictures can be included, but the author calls source code "the absolute best reference." The suggestion is to point Claude Fable 5 at the folder of a library or design component and tell it what to look for, even if the code is in a different programming language. According to the author, this provides much richer detail about markup and structure than a screenshot.